# Case study: ad-hoc data requests at Descript

**Company.** Descript is an AI-powered video editing platform and one of the startups featured in Anthropic's Claude Tag guide for startups, dated November 13, 2026. Claude Tag is Claude working inside Slack channels, where teammates tag it and it draws on connected tools.

**The general problem.** The guide observes that every function at a fast-growing startup asks for numbers, which leaves the data team choosing whose request to serve first. Its answer is to connect Claude Tag to the data so that people can put questions in plain English and skip the queue.

**What Descript did.** Claude Tag became the first line of support for data requests and initial analyses. Product, growth, RevOps and finance ask in Slack, and the answers are grounded in Descript's dbt models.

**One user's result.** Daisy Zhang, head of growth marketing, said: "I used to write complicated SQL and refresh the numbers by hand every week or month. Now I've replaced several data-team dashboards with my own Claude artifacts, and I no longer refresh them by hand." Her recurring reporting prep dropped from days to hours.

**What the data team does now.** It tracks the artifacts that Claude generates in order to learn which data assets matter most across teams. Its own hours go to strategic questions and to building the context that self-serve depends on.

**A product manager's view.** Jen Huhn, monetization PM, tied the outcome to that context: "The promise of business intelligence has always been self-serve for business users. I'd never seen it actually realized until we had Claude Tag set up with immense context for our data."